Reading is the only intended use for some Enterprise Frontier Safeguards (EFS) setup files. A customer's engineer who wants to see each of the seven roles' policies in full before an Amazon S3 setup can study them, but must neither deploy them nor reuse a trust policy from them, despite the deployment steps in their headers. These read-only files are the CloudFormation template and Terraform file as published in Anthropic's documentation.